Two services at a murder-mystery party company call Claude Fable 5.2 over raw HTTP. One lists its backup model explicitly and the other uses a one-word shorthand. The team wants both to share a single header constant.

The constant should be `anthropic-beta: server-side-fallback-2026-07-01`. The Claude API's beta `fallbacks` parameter, which re-runs a policy-declined request on another model in the same call, has two forms:

```
"fallbacks": [{"model": "claude-opus-4-8"}]
"fallbacks": "default"
```

The array form works with either `server-side-fallback-2026-06-01` or `server-side-fallback-2026-07-01`. The scalar `"default"` form needs `server-side-fallback-2026-07-01`, so the June value would cover only one of the two services. These are the only accepted values; any other `server-side-fallback-*` string returns a 400. Whichever header is sent, the Batches API rejects the parameter, and Amazon Bedrock, Vertex AI and Microsoft Foundry do not offer it.